Before building an export job for a veterinary clinic's appointment assistant, a contractor wants to confirm that Anthropic is already recording staff views of the clinic's Claude API content. A query of the audit feed returns nothing, and she cannot tell whether that reflects no views or no enrollment.

The feature in question is Access Transparency, which writes an event to the Compliance API Activity Feed each time an Anthropic employee views covered content. To learn whether it is enabled, the organization contacts its Anthropic account representative. The same contact handles a request to get it if it is not on yet.

Access Transparency is available to eligible customers, and the contract terms or the representative can settle eligibility. The contractor's next step is to ask the clinic to reach its representative.